An IT lead at an architecture studio long ago stopped staff from hooking their own local tools into Claude Desktop by setting `isLocalDevMcpEnabled` to `false` in the managed profile, the policy deployed to each Mac, Windows PC or Linux machine. After the move to the Enterprise Admin Console, an architect adds a local MCP server and it works.

On a device that uses the console's configuration, the profile's `false` value applies only to local (stdio) servers in the console's managed MCP servers. It doesn't block local MCP servers that users add themselves.

To keep blocking those, the IT lead turns off **Allow local MCP servers** on the console's **Connectors** page. Since the console's configuration replaces the profile's, this belongs on the checklist to finish before users sign in.